A data-cleaning agent at a survey research company can run all weekend with no one watching. The team's workaround is a rota: someone checks in on Saturday and stops the agent by hand if it has been flagged.

Automatic pause, part of risk detection in self-hosted Claude Managed Agents, can do the stopping. On the **Risk detection** page in the console on your server, click **More actions**, turn on **Auto-pause**, and confirm. The guidance on pausing agents automatically explains which agents get paused.

The team should weigh what a pause does before confirming. It stops all of the agent's running sessions, blocks new sessions, and ends the sandboxes of all its sessions. Resuming the agent doesn't bring those sandboxes back, so a weekend job that depends on its sandbox would not find it there after a resume.